`experimental-claude-tag-2026-10-21` is the beta header for the Claude Tag API, which entered beta on October 23, 2026 to read and change Claude Tag settings in Slack. Its endpoints sat under `/v1/organizations/claude_tag/`. Calls needed an Admin API key with the `read:claude_tag` or `write:claude_tag` scope, created in claude.ai by the organization's primary owner. Claude Enterprise organizations could use it; Claude Platform (Claude Console) organizations could not.